The Rystad Energy - Ask Data plugin for Claude handles two steps of working with Rystad's data cubes, the proprietary datasets such as UCube and PowerCube. It finds which cubes in the user's Rystad subscription can answer a given question. It also queries a cube for a specific question and returns the figures together with the dimensions, units and filters that were used to produce them.